Mei maintains an internal job scheduler that launches Claude Code non-interactively and picks sessions up again later. One of her hooks postpones certain tool calls. When the scheduler reopens such a session, the postponed call runs, and she wants her application to be able to prevent that.

Claude Code has an environment variable for this case: `CLAUDE_CODE_DISABLE_DEFERRED_TOOL_RESUME`. Version 2.1.328 (November 19, 2026) added it so that a host, meaning the program that launches Claude Code, can stop `claude -p --resume` and `--continue` from running a tool call that a hook deferred.

Mei's scheduler is the host here. It sets `CLAUDE_CODE_DISABLE_DEFERRED_TOOL_RESUME` in the environment of the `claude -p` process that it starts with `--resume` or `--continue`. The variable covers both ways of picking a session up, and it needs Claude Code 2.1.328 or later.